Customer questions at Amara's furniture shop arrive both in her own inbox and in a support mailbox that she shares with two coworkers. She has been pasting threads into Claude by hand and asks her IT contractor what access Claude would need to read them directly.

Claude's Microsoft 365 connector handles Outlook email for work and school accounts once a Microsoft Entra Global Administrator has granted consent. The email permissions it requests during authentication include `Mail.Read`, which reads email messages; `Mail.ReadBasic`, which reads metadata such as sender, subject, and date; and `Mail.Read.Shared`, which reads emails in mailboxes the user has access to. The last one covers the support mailbox, provided Amara has delegate access to it in Microsoft 365. These are delegated permissions, so Claude sees only mail that Amara herself may view.